At a ticketing company for small theaters, the seat map lives in a repository called `frontend` and the pricing logic in one called `backend`. A Python developer wants an agent to see both, in separate folders.

In Claude Managed Agents (beta, header `managed-agents-2026-04-01`), the session's `resources` list takes one dictionary for each GitHub repository:

```python
resources = [
    {
        "type": "github_repository",
        "url": "https://github.com/org/frontend",
        "mount_path": "/workspace/frontend",
        "authorization_token": "ghp_your_github_token",
    },
    {
        "type": "github_repository",
        "url": "https://github.com/org/backend",
        "mount_path": "/workspace/backend",
        "authorization_token": "ghp_your_github_token",
    },
]
```

The `url`, `mount_path` and `authorization_token` fields are written separately inside each entry. The `url` must be the HTTPS form without a `.git` suffix, `mount_path` names the directory under `/workspace` that receives the clone, and the token is used for cloning and pushing. The list is passed as `resources` to `client.beta.sessions.create`.